**Tunnel for a local MCP server**

A tunnel exposes an MCP server that is still running on the developer's own machine, so that it can be tested in Claude as a custom connector (a server added to a Claude account by URL). It is needed because Claude connects to such connectors from Anthropic's infrastructure over the internet and can't reach `localhost`. Keep in mind that a server without authentication, like the quickstart `roll_dice` server, lets anyone who can reach it call its tools.